An AI diligence statement, which acknowledges AI's role in a project and the author's responsibility for the result, can itself be drafted with AI help. Any AI tool can be used for this, Claude included. The process takes about 10 minutes, and it works best when the author brings specifics about the project and about their review process.